The process-letter skill in the Investment Banking plugin of Anthropic's anthropics/financial-services repository offers guidance on bid deadlines in sell-side M&A processes. It says deadlines should be "firm but reasonable". The typical periods it gives are 2-3 weeks for indications of interest (IOIs), which are the first-round submissions, and 3-4 weeks for final bids.